**Half our product is a chat box and half is auto-generated summaries that nobody can steer. How should I handle Claude user profiles for the second half?**

We're tiny, so I'm not sure whom to check with either.

**Answer:** Ask before you build. End users are the people outside your company who use your product or service. If your end users cannot direct or prompt the model, consult your Anthropic account team before creating any user profiles, the Claude Platform records that separate one end customer's requests from others'.

The account team also handles general doubts, such as being unsure about one part of your product or not having heard from Anthropic that your platform needs profiles. With no account team, take those doubts to [Anthropic support](https://support.claude.com/en/articles/9015913-how-to-get-support).